Workload Identity Federation replaces API keys with short-lived tokens, and in a Claude Platform organization it is one of two ways to improve on IP allowlisting used alone. The other is setting a short key expiration. IP allowlisting (beta) accepts covered requests only from listed IP ranges, so it restricts where a key works while leaving the key's lifetime untouched. Either measure limits a credential in time, which makes it safer than relying on the allowlist alone.